An `@` before the date marks the Google managed form of the Claude Opus 4.5 ID: Claude Models on Google Cloud (Google managed) uses `claude-opus-4-5@20251101`. A hyphen in that position gives `claude-opus-4-5-20251101`, the ID on Claude Models on Google Cloud (Anthropic managed). With no date at all, the string is `claude-opus-4-5`, which is how both Microsoft Foundry and Claude Platform on AWS identify Claude Opus 4.5.